A contact's lead score should reach the user as a raw score or a percentile, and never as a label. That value comes from the `leadScores` property, which Claude fetches in two calls: `commonroom_get_catalog` to learn which Contact properties this workspace has, followed by `commonroom_list_objects` with a `properties` list limited to what the question requires. The Common Room plugin's contact-research skill sets both the call order and the rule on scores.